An engineer at a drone-mapping company would rather do the math locally than accept proofs calculated by the same server whose access-event history she is checking.

Claude Platform's transparency log allows that. The log, a beta part of Access Transparency (available to eligible customers), follows C2SP tlog-tiles, an open specification at https://c2sp.org/tlog-tiles. Under it, a log is served as signed checkpoints, which state the log's size and root hash, plus static, cacheable tiles of hashes and entries. A client can fetch the hashes and compute every proof itself.

She reads the log through the Compliance API and points tooling built for tlog-tiles at the data, since such tooling can parse its checkpoints, tiles and proofs. The approach is familiar from elsewhere: Certificate Transparency and the Go module checksum database are built on the same transparency log technique.